A grant-writing tool corrects typos in the user's old messages before resending the conversation to Claude Fable 5.2. Live chats now fail with an error, while the overnight bulk jobs, built by the same code, finish without complaint.

Preserved thinking explains both results. Claude Fable 5.2 uses it, so the thinking blocks in the history, which carry the model's thinking from earlier turns, depend on what came before them. When a harness changes the system prompt, the tools, or an earlier message between requests, the thinking blocks after the changed point become invalid.

The two APIs react differently by default. The Messages API, which serves the live chats, rejects the request. The Message Batches API, which runs the overnight jobs, drops those blocks. The tool should stop editing earlier messages and add any correction as new content at the end of the history.